After two companies merged, Devon, the revenue operations manager, inherited one sales team on Gmail and Slack and another on Outlook and Teams. Their customer database uses stage names that the company invented. He dreads writing a configuration for each group.

With version 2.0 of Anthropic's Sales plugin, from the anthropics/knowledge-work-plugins repository, he doesn't have to write one. Its skills read the CRM's own stages and fields instead of assuming one vendor's setup, so the company's custom stage names are read as they stand. The skills also work the same on Gmail or Outlook, and on Slack or Teams, which covers both halves of the merged team. No settings file is needed. If a skill cannot find something, it asks once for it.